How long does the record of an agent's run last? In Claude Managed Agents (beta), it lasts until the developer removes it. If an agent spends an afternoon searching a codebase with `grep` and fixing files with `edit`, the transcript of that work remains for as long as nobody deletes it. The object behind this behavior is the session, which is a stateful resource.